`sandbox.enabled` and `sandbox.failIfUnavailable` take their managed value whenever an organization sets them in Claude Code managed settings. Array keys in the `sandbox` object work differently: Claude Code merges them across the settings scopes that the session loads, so a developer can append entries of their own. Managed-only locks exist for limiting which sandbox settings developers can change.